**Code execution rates at a glance**

The code execution tool of the Claude API, which runs Bash commands and file operations in a sandboxed container, is metered by execution time whenever the request lacks `web_search_20260209`, `web_fetch_20260209` or a later version of those tools. Three numbers define the charge:

- Minimum execution time: 5 minutes.
- Free usage: 1,550 hours per month for each organization.
- Usage past the free hours: $0.05 USD per hour, per container.

This time is tracked apart from token usage.